An orchard co-op's harvest-scheduling agent got a new environment key days after the last backup. That backup has since been restored on Kubernetes, and `helm upgrade` fails even with the servers ready.

Self-hosted Claude Managed Agents runs a Job that checks each environment's key against the database, and the restored database lacks the newer key. What to do depends on that Job's log. If it says `Secret {namespace}/{name} records key {key}`, delete the Secret that the line names:

```bash
kubectl -n <namespace> delete secret <name>
```

Then run the server's `helm upgrade` once more. The upgrade recreates the deleted Secret with a new environment key.

The deletion is right only for that log line. When the Job's log shows a different error, the co-op's operator keeps the Secret and fixes that error instead.